**Whenever I ask an AI about my experiments, I get bland textbook answers, and I have to re-explain my project in every new chat. Does Claude Academy cover this?**

It does. AI Fluency for Scientists (beta) has a section called "Give AI the context and goals it needs," which starts from the point that AIs tend to give generic answers unless they have context about your work. The section shows what an AI needs to know to be helpful and how to make that context persist between sessions. When you finish it, you have an AI that already knows your research, your methods and your goals, plus five experiments to try with it.